Voyage AI allowed 300 requests per minute according to the Claude Cookbook's February 2024 notebook on retrieval-augmented generation with Claude and Pinecone. To keep a large upload running under that limit, the Python code waits five seconds after a failed embedding call on the Voyage client `vo` and repeats it, leaving the loop only on success. The error this retry pattern was added to avoid is `RateLimitError`:

```python
done = False
while not done:
    try:
        res = vo.embed(descriptions_batch, model="voyage-2", input_type="document")
        done = True
    except Exception:
        sleep(5)
```